The Admin API serves both Claude Console (Claude Platform) and Claude Enterprise (claude.ai) organizations, though each type authenticates with its own kind of Admin API key and reaches its own subset of endpoints. The subsets overlap in three places: the member and invite endpoints, which are the same endpoints for both types; the IP allowlist endpoints, which are in beta; and the Usage and Cost Analytics API.